**Does elapsed time eat into a Managed Agents budget, or is it purely usage-based?**

Time counts. A Claude Managed Agents (beta) session budget is compared against the session's list cost, its running total at public list rates, and three things feed that total:

- Session running time, at $0.08 USD per hour
- Web searches, at $10 USD per 1,000 searches
- Model tokens, at the list price of each model that served them

As an example, five hours of running time adds $0.40 and 200 web searches add $2, both on top of token charges. Tokens have no single rate, because each served model is priced at its own list price.